A lab technician who scripts in Python has written a conversion function and packaged it for Claude, but has not yet connected it to an actual question. She wants to send a prompt and have the function available.

With the Python Claude Agent SDK, the link is `ClaudeAgentOptions`. Her `converter_server` is an in-process MCP server made by `create_sdk_mcp_server`, holding a custom tool named `convert_units`. She registers the server in `mcp_servers`, pre-approves the tool in `allowed_tools`, and iterates over `query` with `async for`:

```python
import asyncio
from claude_agent_sdk import query, ClaudeAgentOptions


async def main():
    options = ClaudeAgentOptions(
        mcp_servers={"converter": converter_server},
        allowed_tools=["mcp__converter__convert_units"],
    )
    prompt = "What is 72°F in Celsius?"
    async for message in query(prompt=prompt, options=options):
        print(message)


asyncio.run(main())
```

The same `options` object can be reused for several prompts. A single-shot `query()` raises after yielding an error result, so a `try`/`except` belongs around the loop.